To count online lookups in her film recommendation bot, a developer scans Claude's reply text for phrases like "I'll search for". The tally is unreliable, since the wording changes from answer to answer.

The Claude Messages API reports the number directly. When a request includes the web search tool, which lets Claude query the live web, the response's `usage` object holds a `server_tool_use` object, and `web_search_requests` inside it gives the number of searches that the request ran. It appears alongside the token counts:

```json
{
  "usage": {
    "input_tokens": 6039,
    "output_tokens": 931,
    "server_tool_use": {
      "web_search_requests": 1
    }
  }
}
```

Here the request ran one search. She can drop the phrase matching and log `web_search_requests` together with `input_tokens` and `output_tokens`. Both kinds of figure matter for cost, because web search usage is charged in addition to token usage.